Claude Platform on AWS provides the web fetch tool, which lets Claude retrieve full content from specified webpages and PDF documents, on all models. It does so through two APIs. In the Messages API, a `web_fetch` tool is added to the request's `tools`. In Managed Agents, web fetch belongs to the agent toolset and is on by default once the toolset is added, without `max_uses`, `citations` or `cache_control`. This availability is identical to that of the Claude API.